**Q: I've heard the On-Call Kit says to look at metrics before digging through config during an incident. Do I have that the right way round?**

You do. An example process entry in the `lessons.md` template of Anthropic's On-Call Kit (anthropics/oncall-kit) states the rule as "query the data first, then theorize." Its reasoning is that config tells you what *could* go wrong, while metrics tell you what *did*.

The illustrative entry, dated 2026-06-14 and tagged #process, describes an hour spent on a plausible config theory that the metrics didn't support. It gives the root cause as config review before data review and lists the fix as n/a, since it is a process lesson. The example notes that the lesson was promoted to rule 5 of the kit's `CLAUDE.md`.